**A plugin version reads `scan_unavailable`. Did its scan break, or is something else going on?**

Either is possible. When content scan results are unavailable, the Plugins API shows `scan_unavailable` on every scanned version in the response, even one whose scan is `completed`. Narrow it down like this:

1. Read the version again after a few minutes, and act on the result if it changed.
2. Otherwise, list the plugin's versions. Act on any different result shown there for this version.
3. If another scanned version in that list does not read `scan_unavailable`, this version's scan could not run, so get a new scan.
4. Otherwise, results might still be unavailable. Don't upload, and return to step 1 until a limit of your own.

With the `ce-plugins-2026-09-01` beta, the value has hyphens in place of underscores.